**Checking how much Claude usage is left and when it resets**

To find out how far you are into Claude's five-hour limit, or how long until it resets, look for the "Current session" heading, which reports the amount used and the time remaining. To learn when your weekly allowance next renews, look on that same page for the next reset time. Both are in Claude under Settings > Usage, which you can open at claude.ai/settings/usage.